To have Claude work on a task with a small business's own tools, such as Shopify, Gusto, or Square, an owner follows a short sequence in Claude Cowork: install a plugin, run `/smb-onboard`, connect the tools, and pick a task. The plugin installed at the start of that sequence is Claude for Small Business.